**Using the company's existing login service on another domain**

Sofia, an architect at a media company, doesn't want to build login into her MCP server. The company's identity provider already runs on a separate domain, and producers use Claude for PowerPoint through Microsoft Foundry.

The Claude for M365 add-ins on third-party platforms allow that arrangement. A connector's authorization server can be on a different origin from the MCP server, such as an identity provider's, under these conditions:

- The MCP server names it in protected-resource metadata (RFC 9728).
- It meets every OAuth sign-in requirement, including open registration, meaning dynamic client registration for a public client with no secret.
- It serves its own metadata, as in RFC 8414 or OpenID Connect Discovery, with an `issuer` that matches the entry in `authorization_servers`.

Sofia should confirm registration first. Microsoft Entra ID doesn't offer dynamic client registration, so an MCP server can't name Entra ID itself.